`display_name` and `metadata` edits on a vault credential count as restricted Claude API calls in a `limited` cloud sandbox in Claude Managed Agents (beta), and so does creating or updating a vault. These calls return 403, in stages from December 14, 2026 with another organization's key and from a later date with the session's organization's key. The first field is `displayName` in Java and PHP and `DisplayName` in C# and Go, and the second is `Metadata` in C# and Go.